A network team reviewing firewall changes for Claude Platform MCP tunnels (research preview) should expect a request for three outbound port and protocol pairs from the Kubernetes cluster: 443 TCP, 7844 TCP and 7844 UDP. Allowing 7844 on TCP alone does not meet the stated requirement for the Helm deployment. The 443 rule is for `api.anthropic.com`, and the pair of 7844 rules is for the tunnel edge.